**Our groups sync into Claude Enterprise from our identity provider. I figured I could script a quick API call to pull one person out of a synced group. Will that work?**

It won't. An RBAC (role-based access control) Group that was provisioned by an identity provider has the source type `"scim"`, and the Claude API doesn't allow changes to the membership of those groups. So the beta Remove RBAC Group Member endpoint, `DELETE /v1/organizations/rbac_groups/{rbac_group_id}/members/{user_id}`, can't take a user out of a SCIM-provisioned group. Before you write the script, sort out which of your Claude Enterprise organization's groups came from the identity provider, and leave those out of it.